The REVIEW.md file of anthropics/anthropic-sdk-ruby, which holds the code review instructions for the Anthropic SDK for Ruby, is mostly generated. One part, headed "This repository's own rules", is where rules for reviewing the repository's hand-written code go. Of everything outside that part, the file says: "The generator writes the rest of this file." A change anywhere else in REVIEW.md therefore belongs in the generator.